Claude Opus 4.7, Claude Sonnet 4.6, and older models are not compatible with skills that an MCP server delivers alongside its tools. HIPAA sessions are excluded from the capability as well. Anthropic listed these limits in the Claude changelog on November 24, 2026, in the entry introducing the beta feature Skills over MCP.